**Q: Can Claude in Word follow our firm's playbook, or does it just do generic edits?**

A: It can follow your playbook through Claude skills, which are reusable instructions that encode a team's playbooks and standards. According to Anthropic's article "Claude for the legal industry," skills in Microsoft Word handle drafting, redlining and clause-by-clause comparisons against those playbooks, tracking every change and explaining the reasoning behind it. They also cover the rote work between turns of a document. That includes scrubbing internal comments before a draft goes to the counterparty, running a final formatting check on an execution copy, and pulling fallback language from approved playbooks.